A higher eval score is easier to believe when the reader can look at the outputs behind it. After hill-climbing a Claude-powered app, select two or three cases that display the behavior the edits aimed at, and for each one lay the original version's conversation next to the winning version's conversation on an identical prompt. The `/claude-api hillclimb` report refers to these exhibits as before/after transcript pairs.